**How to Write Conversation Starters for the S&P Global Sales/BD Tear Sheet**

Conversation Starters is section 7 of the Sales/Business Development template in the S&P Global plugin's tear-sheet skill (anthropics/financial-services repository). It gives a sales rep suggested talking points for a meeting with a prospect, and it is the first section cut when space is constrained. These are the steps the template sets for Claude.

1. **Write 2-3 starters and frame each as a question.** They are synthesized from the data elsewhere in the tear sheet.

2. **Anchor each one to a strategic priority.** Every starter must reference a specific priority from Section 3, Strategic Priorities, which lists what the prospect's leadership is focused on. The template's reason is blunt: generic questions are useless.

3. **Add a persona tag.** A persona is the role the question suits, for example (CTO), (CFO), (CDO), (Head of Data), (VP Engineering) or (Head of Procurement). An opener for a CTO differs from an opener for a CFO. If the user said whom they are meeting, write starters for that persona only. One of the template's patterns reads: *(VP Strategy/Corp Dev)* "I noticed [Company] recently acquired [target] — does that change your approach to [capability]?"

4. **Run the validation test before finalizing.** Check that the starter holds at least one specific number, date, product name or initiative name taken from the tear sheet. "How are you thinking about AI?" could apply to any company in the sector, so it fails. A specific question demonstrates preparation.

5. **Label the section.** Mark it clearly as Claude's synthesis, because it is not raw data returned by the tools.